**An end customer with customers of its own**

Some businesses that a platform onboards pass Claude along to a further set of customers. For example, Example Co gets Claude through a platform's Google Cloud project and then serves Claude to its own clients. Onboarding Example Co to Enterprise Frontier Safeguards (EFS, beta) on Claude Models on Google Cloud (Google managed) departs from the ordinary path for that reason. What the platform must follow here is the set of customer eligibility rules.